The Eulerian Marketing Platform MCP, which links Claude to a Eulerian Technologies account, lets Claude deploy and monitor two kinds of activation: server-to-server (S2S) and tag management system (TMS). Its Claude marketplace listing also covers cloning and estimating campaigns and troubleshooting activation errors. The activation tools it lists include:

```
mcp_activation_s2s
mcp_activation_s2s_estimate
mcp_activation_s2s_order
mcp_activation_tms
mcp_activation_tms_estimate
mcp_activation_tms_order
mcp_activation_runtimeerror
```